During standups, a team's meeting-notes utility should print Claude's summary to the console as it is written and also keep the whole reply for archiving. The developer assumed this meant two requests, one for display and one for storage.

One pipeline in the Anthropic Java SDK does both, using `MessageAccumulator`, the helper that rebuilds the final message from stream events:

```java
MessageAccumulator accumulator = MessageAccumulator.create();
try (StreamResponse<RawMessageStreamEvent> streamResponse = client.messages().createStreaming(params)) {
    streamResponse.stream()
        .peek(accumulator::accumulate)
        .flatMap(event -> event.contentBlockDelta().stream())
        .flatMap(deltaEvent -> deltaEvent.delta().text().stream())
        .forEach(textDelta -> System.out.print(textDelta.text()));
}
Message message = accumulator.message();
```

Order matters. `peek(accumulator::accumulate)` sits ahead of the two `flatMap` steps, so the accumulator gets the raw events before they are narrowed to text for printing. `accumulator.message()` throws unless the stream was read to its end.